The first standing instructions for a houseplant-care assistant are proving hard to write. Its developer has never seen a complete, real example, and the ones circulating on forums claim to be "what Claude is told" with no proof of origin or model version.

Such standing instructions are called a system prompt, and Anthropic publishes the one that Claude Fable 5.1 uses on claude.ai and in the Claude apps. It sits in the Claude Platform release notes at https://platform.claude.com/docs/en/release-notes/system-prompts/claude-fable-5-1.

The address ends in `claude-fable-5-1`, the same string as the model's ID on the Claude API, so the version is never in doubt. The developer can read the published text there and drop the forum copies. He should keep in mind that Claude Fable 5.1 is a legacy model and that Claude Fable 5.2 is the current Fable model.